**Message Batches API and the preserved-thinking check**

The Message Batches API answers 200 whether or not a request gets the error from the preserved-thinking check, which rejects replayed `thinking` blocks that no longer match their conversation. A batch's 200 therefore shows neither a pass nor a lack of enforcement. The enforced path is proven by the self-test of the probe script, run with a test key and never against production traffic:

```text
python3 shared/preserved-thinking-migration/drop_block_probe.py --self-test --model <the target model id> --yes --mode error   # expect the 400 instead
```